A script written during the OpenTelemetry beta of the Claude API does not break, and it goes on seeing the old field names, such as `delivery_health.last_error`, in responses about telemetry destinations (the endpoints to which the API exports spans). The same holds for an SDK or CLI version that shipped while the beta ran. To get the new names instead, a developer removes one request header and updates the code that parses responses. The header to take out is `anthropic-beta: telemetry-destinations-2026-08-11`.